A recruiter has told Claude which chat app her agency uses while customizing a plugin. She asks what still has to happen before the plugin can actually reach it.

Two steps remain in the MCP workflow of the cowork-plugin-customizer skill, which is part of the cowork-plugin-management plugin in Anthropic's anthropics/knowledge-work-plugins repository.

Step 5 is "Connect if needed". If the chosen MCP (the connector for her app) isn't connected, the skill tells Claude to call `suggest_connectors`, which renders a Connect button for her:

```json
{ "directoryUuids": ["uuid1", "uuid2"] }
```

Step 6 is "Update MCP config". Claude is told to add the server to the plugin's MCP configuration using the `url` from the results of `search_mcp_registry`, the tool that searches the MCP directory. If her app was already connected, only step 6 applies.